**Finding the agent definition and principal that a session captured**

To learn how an agent was configured at the moment a Claude Managed Agents session began, read the snapshot in the response to `POST /v1/sessions` (beta): the `agent` field of the object marked `type: "session"`. The same snapshot records the execution principal. A value of `{"type": "service_account"}` there means that runs carry no customer-named principal. The field is never absent, and its name is `agent.execution_identity`.